The `system` parameter in the Claude Cookbook tutorial "How to build a RAG system using Claude and MongoDB" (March 6, 2024) assigns Claude a venture capital tech analyst role in a Python request to `claude-opus-5-5`. The sample output follows that role, using the words "As a venture capital tech analyst". Claude gives three reasons to consider Alibaba and three risks, which are regulation, competition and geopolitical tensions. It closes by warning that its information is based on limited data points.

```python
system="You are Venture Captital Tech Analyst with access to some tech company articles and information. You use the information you are given to provide advice.",
```